A drop in the number of executed tests is the evidence that explains a made-up incident in Anthropic's On-Call Kit (anthropics/oncall-kit). In that scenario, a lint rule change leads the skip-filter configuration to match too much, so the continuous integration (CI) system silently skips tests while still passing, and the engineer who reports it sees no alert. The fix is a revert of the filter change, after which the executed-test count comes back. This story is told in the fictional test fixture INC-2001.